A warehouse systems developer watches an agent grind through its morning check for items running low, making call after call for minutes on end. He wants evidence that a different design would finish faster.

Anthropic's StockPilot workshop (Code with Claude 2026) measured exactly this case with task F1, the daily low-stock sweep. Before decomposition, F1 took 488 seconds and 102 tool calls. Afterward it took about 100 seconds and 3 scripts. The workshop's second build cycle makes the relevant change: the participant counts tool calls in the F1 transcript by name, drops the data-dump tools, and lets the agent use Bash over the CSV files instead. One of the workshop's smell tests says a tool returning more than 2k tokens points to code execution. Verification runs as:

```bash
uv run evals --agent starter --task F1
```